A paralegal at a small firm spends her mornings switching between government websites and her conversations with Claude, and she wonders whether Claude could reach legal material through a direct connection. One option is Lawstronaut, a plugin listed in the Claude marketplace. It connects Claude to the Lawstronaut MCP, where MCP stands for Model Context Protocol. The listing describes the Lawstronaut MCP as "a fast, developer-friendly Model Context Protocol server," and the data it serves is legal data such as legislation, regulations and case law. To set it up, she opens the plugin's page at claude.com/marketplace/plugins/lawstronaut and selects "Add to Claude," which opens in a new tab. The words "fast" and "developer-friendly" are the listing's own description of the server.